**The `slack_parent_channel` settings level**

`slack_parent_channel` appears among the levels under `sources` in `anthropic_beta_claude_tag_slack_channel`, the Claude Tag Slack channel resource of the public beta Anthropic Terraform provider. The `sources` attributes say which settings level a value comes from. Inside `slack_parent_channel` is a read-only String called `slack_channel_id`. Here it holds the parent channel's identifier, which starts with `slch_`.

```text
sources.enabled.slack_parent_channel.slack_channel_id
sources.environment_id.slack_parent_channel.slack_channel_id
```